**Supermetrics Ads & Marketing Analytics: what the plugin covers**

Supermetrics Ads & Marketing Analytics is a plugin listed in the Claude marketplace. Its subject is marketing data: advertising analytics, marketing reporting, PPC (pay-per-click advertising), paid social, SEO (search engine optimization) and organic social, meaning social activity that is not paid advertising.

The listing names the platforms it works with. On the advertising side these are Google Ads, Meta Ads (Facebook, Instagram), TikTok Ads and LinkedIn Ads. Beside them it names GA4 (Google Analytics 4), Search Console, Shopify and HubSpot, and it adds "150+ more".

Much of what the listing offers is recurring monitoring. It describes weekly reports, daily checks, audits and alerts, and it gives five topics that these cover: ROAS (return on ad spend), search terms, wasted spend, budget pacing and ad fatigue. Agency client reports, dashboards and campaign management are also part of the offer.

The plugin goes beyond reporting in the area of social media. According to the listing, it handles social media scheduling and posting, which means scheduling social posts and replying to comments.

One rule in the listing governs the line between looking at data and acting on it: "Read-only analysis; changes need your OK." The analysis reads data without altering it, and a change requires the user's approval.